Two Claude models can receive the same prompt and the same level name and still spend different numbers of tokens, because Anthropic calibrates each model differently. The control involved is the Claude API's effort setting, which decides how many tokens go into a response. A team that switches an application from claude-opus-4-8 to claude-opus-5-5 cannot assume that its earlier token figures for `high` carry over. Running one prompt at each effort level on the new model shows what that model spends.